**What counts as a "Professional AI Tool" in the CoCounsel Legal connector terms?**

The Usage Terms on the Claude marketplace page for the Thomson Reuters CoCounsel Legal connector define it as "a third-party application or service whose primary purpose is to perform legal, audit, tax, compliance, or accounting research, analysis, drafting, summarization, automation, or similar tasks using artificial intelligence." The definition has several parts. The tool comes from a third party, the listed work is its primary purpose, and it does that work with artificial intelligence. Five fields are named, so the term reaches beyond legal work to audit, tax, compliance, and accounting. The definition matters because users of the connector must not provide or make Thomson Reuters content available to another Professional AI Tool.